What should go in and what should come out? A developer wiring a parking-garage operator's occupancy-report agent into an existing Python web server asks this before writing the function that receives Anthropic's calls.

Anthropic's sample Python webhook handler for Claude Managed Agents self-hosted workers (beta on the Claude API and Claude Platform on AWS) has a shape worth copying:

```python
async def handle(raw: bytes, headers: dict[str, str]) -> tuple[dict[str, str], int]:
```

The inputs are the raw request body as bytes and the request headers as a dictionary. Both feed the signature check, `client.beta.webhooks.unwrap(raw.decode(), headers=headers)`, where `client` is an `anthropic.AsyncAnthropic` instance. The output pairs a response body with an HTTP status code, for example `{"status": "ok"}, 200` after the queued work finishes. The garage's route passes the body and headers in, then sends the returned pair as its response.